**Claude for Small Business: What the Package Contains**

Claude for Small Business is an offering from Anthropic whose availability was announced in the Claude changelog. Anthropic describes it as a package made of two kinds of things. The first is connectors, which link Claude to outside software. The second is ready-to-run workflows, which are jobs already set up so that a business can start them. Both are aimed at the tools that small businesses already depend on, so the package works with software a business is likely to be using now.

Seven tools are covered: Intuit QuickBooks, PayPal, HubSpot, Canva, Docusign, Google Workspace, and Microsoft 365. The changelog entry sums up the offering in one line: "One toggle puts Claude to work in QuickBooks, PayPal, HubSpot, Canva, Docusign, Google Workspace, and Microsoft 365." It files the release under the product Claude and the feature Plugins.

Alongside the package, Anthropic made a course available called AI Fluency for Small Business. The course costs nothing and is offered on demand, meaning a learner can take it when they choose rather than at a scheduled time.

A reader who wants to summarize the release can hold three points together: Claude for Small Business bundles connectors with prepared workflows, it reaches seven named business tools, and a free companion course was released with it.